Keeping Claude from launching subagents in Claude Code can be done at two scales. To shut off the Agent tool for starting built-in and custom subagents alike, deny the bare name `Agent`. To block only one, put that subagent's name in parentheses, as in `Agent(my-custom-agent)` for a custom one or `Agent(Plan)` for Plan. The single-subagent pattern is written `Agent(AgentName)`.

```json
{
  "permissions": {
    "deny": ["Agent"]
  }
}
```